**What "reproducible" requires of a Claude eval**

A reproducible eval is one whose results for a Claude API application can still be trusted when it is run again later. Three conditions apply. The dependencies are pinned, the environment is specified, and the case set is versioned together with the grader, the function that turns an output into a score. A grader change has a further consequence: scores from before the change are not comparable with scores from after it.